**Design note: what Auto in unified Claude reads and what Anthropic retains**

*Scope.* Auto is the model router in the new unified Claude experience, in beta for Enterprise plan organizations. Choosing a model for a chat produces two kinds of data: routing requests with their answers, and a router classification. Each is handled differently.

*Input to the routing request.* A Claude model reads at most 2,000 characters of the first message in the chat, along with the types of any attached files. When that message is merely a greeting or plain chat, the next message gets the same treatment, and the third message is the last one examined.

*Standard retention.* Every routing request is kept by Anthropic for 28 days, together with account and tool details and the answer it received. Deleting the chat doesn't shorten this period. An organizational retention period that ends sooner doesn't shorten it either.

*Extended retention.* Three conditions lengthen the 28 days:

- The request is flagged for safety.
- The request is under a legal hold.
- The organization's agreement with Anthropic specifies a longer period.

*Terms and exports.* Routing requests fall under the same terms as the organization's chats. They are not currently part of data exports, so an export won't contain them.

*The classification.* The router classification is stored in two places: with the chat and in Anthropic's usage records. After a chat is deleted, the classification stays in the usage records.